A freelance architect bills clients in stages, and her drafts often change: a site visit gets added, a duplicated charge needs removing, and she likes to see every line before the bill is settled. She asks whether Claude, connected to her Airwallex account, has anything for editing a bill piece by piece.

The Airwallex plugin in the Claude marketplace lists five tools for working with billing invoices:

```
create_billing_invoice
add_billing_invoice_line_items
delete_billing_invoice_line_items
list_billing_invoice_line_items
finalize_billing_invoice
```

A line item is a single charge on an invoice. Going by the tool names, one creates the invoice, three add, delete or list its line items, and one finalizes it. Her site visit matches the add tool, the duplicate matches the delete tool, and her review matches the list tool.